**Worked Example: Sharing and Adapting a Task Tracker on Claude's Explore Page**

This example follows one artifact, a tool made by describing it to Claude, through a company's Explore page. That page is where people on Team and Enterprise plans find artifacts their coworkers have shared.

**Step 1: The creator reviews the tracker.** An employee has built a task tracker that her team uses as is. Before sharing, she looks at what it contains. Anthropic advises this check because a coworker's version may include the original's files and any saved data that coworker can see.

**Step 2: She shares it.** To share the tracker with her company, she makes sure "Show on Explore" is on. She can take her own work off the page later, and owners can remove anything.

**Step 3: A coworker finds it.** A company's Explore page shows each person only the artifacts they can already open, so the tracker appears for a coworker on another team only if he has that access.

**Step 4: He adapts it.** His team needs different stages and approvals. He chooses "Make your own," which gives him a private copy, and then tells Claude what's different.

**Step 5: He looks further.** Because he likes the tracker, he checks what else its creator has shared.

Klaviyo reported using Explore in a similar way when Anthropic announced the feature on December 9, 2026. Kyle Jiang, the company's Lead AI Architect, AI Apps & Platform, said employees can now easily find useful dashboards and custom tools from other teams and build their own versions instead of starting from scratch. He said Explore has meaningfully helped Klaviyo search and manage artifacts across the enterprise.